Claude Opus 5.6 has a data retention requirement on Claude Platform. With zero data retention (ZDR) or any retention below 30 days, requests return a 400 with the message "In order to access this model, your organization or workspace must have data retention enabled." The exception is an organization that Anthropic has authorized to use this model with ZDR. On a cloud platform, 30-day retention may need turning on. Claude Opus 5.5 and Claude Sonnet 5.6 have no such requirement.